**Sending Web Search calls to your own MCP tool**

To have Claude Desktop on third-party (3P) use your remote MCP server's search tool in place of provider-side search, make sure the tool accepts the search terms in a `query` argument and that devices run version 20.24353.0 or later; older versions still go through the provider. Don't also configure the built-in web search or put `"WebSearch"` in `disabledBuiltinTools`, since either one turns Web Search off. The mapping lives in the server's entry under `replacesBuiltinTools`, with your tool's name as the value:

```json
"replacesBuiltinTools": { "WebSearch": "search_web" }
```